When a job on Claude Platform exceeds what one context window holds, its parts can go to as many as 25 subagents at a time, each running on the next model down from the one in charge. Anthropic found no measurable loss in quality on such work, at about a third less than the lead model would cost by itself at default effort. This arrangement is the orchestrator strategy. The figure applies to oversized work only, and routine tasks need their own measurement before delegation is adopted.